Only with the gateway in Docker has the complete demo been run end to end, the README says, although its steps use the gateway that `../openshell` installs. The Docker option exists for machines unable to run NVIDIA OpenShell's binaries. Prerequisites are Python 3.11 or later and a prior run of `../openshell/`, which installs OpenShell 0.1.2 and checks for Docker, `jq` and the `ant` CLI. The demo in question belongs to Anthropic's `openshell-policy` quickstart and shows its staging phase, Discover, on a single laptop.